Batch actions, in Claude's browser use tool, come with a requirement: execution stops at the first call that fails. When one turn holds several browser calls, the ones after the failure still receive a `tool_result`, but they're never run. The requirement belongs to the tool itself, so it holds whoever drives the conversation. Code that uses the beta browser toolset of the Anthropic Python or TypeScript SDK without the tool runner has to enforce it in its own loop.